**I mostly want to track what rival companies are up to. What does Rhizome AI have that isn't regulator data?**

Rhizome AI's listing in the Claude Marketplace includes a dataset category called "Competitive context." It contains SEC filings, patents and PTAB decisions, PubMed, and RAPS/DIA news. These sources sit in the plugin's main dataset list alongside health authority material from the FDA, the EMA and others. The category matches one of the four customer uses that Rhizome reports, which is to "Keep an eye on competitive intel." The other three uses are building regulatory strategies, understanding clinical expectations, and writing and reviewing documents that face health authorities.